Every few dozen tool calls, Priya's inventory-reconciliation agent runs a function she wrote that counts tokens and chops off the oldest messages. She maintains that trimming code by hand and wants to know whether the Anthropic Python SDK has a setting that manages a growing conversation for her.

The setting is the `compaction_control` parameter. It provides automatic context management for agentic workflows with tool use, where conversations can grow very large as the agent iterates on a complex task. Compaction here means that, once a token threshold is exceeded, the model summarizes the history and the task resumes from that summary alone.

The Claude Cookbook recipe "Automatic context compaction" (November 24, 2025) covers `compaction_control` and calls for Python 3.11 or higher and Anthropic SDK 0.74.1 or later. For Opus 4.6 it recommends server-side compaction.